A small set of simple tools can serve many different requests when something is able to chain them in new orders. Telling a user the time, finding the weekday 11 days from now and scheduling a gym reminder can all come from the same three datetime tools, used in different combinations. Claude does that combining, sometimes in unexpected ways, and the Claude Academy course on Claude with Google Cloud's Vertex AI identifies this ability as the real power of agents.